Two questions apply when a web page finds the Zoom SDK object missing. Can the script URL be reached, with nothing blocking it? Did initialization finish before the code made any method calls? The web troubleshooting guide in the virtual-agent skill of the Zoom plugin for Claude, which is partner-built and published in Anthropic's knowledge-work-plugins repository, recommends confirming both points. It files them under the symptom that `window.zoomCampaignSdk` is undefined.